A setup token suits a Claude Enterprise MCP tunnel when nothing calls for your own certificates. All of the following must hold:

- You can give the deployment a setup token and access to `api.anthropic.com`.
- The certificate authority (CA) key is allowed to be in the deployment.
- You aren't deploying with `kubectl apply` or Kustomize.
- You don't want several clusters to share one CA.

If any item fails, use your own certificates instead.